When a complete tutorial or a detailed API reference is what a user needs, Claude can be asked to fetch the full Microsoft documentation page. For a lookup on any Microsoft technology topic, asking is enough: the marketplace listing states that Claude will search the official docs automatically. Both ways of working come from the Claude plugin called Microsoft Docs.